# How to Check One API Key's Status with curl and the Claude Admin API

This procedure uses the Admin API's Retrieve API Key endpoint to look at the name, status and dates of one key in your organization. It requires an Admin API key.

**1. Set two shell variables.** Put your Admin API key in `ANTHROPIC_API_KEY`. Put the ID of the key that you want to inspect in `API_KEY_ID`. The first variable authenticates you, and the second chooses which key is described.

**2. Build the URL.** The route is `GET /v1/organizations/api_keys/{api_key_id}` on the host `https://api.anthropic.com`. The string path parameter `api_key_id` takes the value of `API_KEY_ID`.

**3. Send the request.** The Admin API key travels as a Bearer token in the `Authorization` header:

```bash
curl https://api.anthropic.com/v1/organizations/api_keys/$API_KEY_ID \
    -H 'anthropic-version: 2026-10-21' \
    -H "Authorization: Bearer $ANTHROPIC_API_KEY"
```

The `anthropic-version` header is an optional string on this endpoint. The call above sends it with the value `2026-10-21`.

**4. Read the descriptive fields.** This excerpt from the example 200 response shows the values to look at:

```json
{
  "name": "Developer Key",
  "status": "active",
  "key_type": "user",
  "created_at": "2024-10-30T23:58:27.427722Z",
  "expires_at": "2024-10-30T23:58:27.427722Z"
}
```

Here the key is called `Developer Key`, its `status` is `"active"` and its `key_type` is `"user"`. Both `created_at` and `expires_at` are timestamps written in the same form, with a date, a `T`, a time with fractional seconds and a final `Z`. The key's secret value does not appear in the response.